Priya builds a small tutoring app on her own and keeps her prompts in scattered text files. She knows they could be better written, but she has no time to study prompt engineering in depth, and her sample answers are pasted in wherever they fit.

On October 14, 2024, Anthropic introduced two capabilities aimed at this situation in the Anthropic Console, its developer console: the ability to improve prompts and the ability to manage examples, both directly in the Console. Anthropic's stated purpose was to make it easier to apply prompt engineering best practices and to build more reliable AI applications. Priya can run an existing prompt through the prompt improver, which has Claude refine it automatically, and she can keep her examples in a structured format in the Console's Workbench.